Anthropic's case study on Steno, a legal support services company, describes why attorneys often look at transcripts from earlier legal proceedings. One example it gives is learning how an expert witness responds to certain types of questions. Another is checking whether a witness has been inconsistent in testimony given in the past.